The Bot JID is a Zoom chatbot credential needed only for the Chatbot API, in a format like `v1abc123xyz@xmpp.zoom.us`. According to the Zoom plugin's Team Chat Environment Setup guide in Anthropic's knowledge-work-plugins repository, it appears only after Chatbot is enabled in the Features tab. To find it, open Features in the left sidebar, make sure the Chatbot toggle is on, expand Chatbot, and scroll to Bot Credentials. Two are listed: Bot JID (Development) for testing and Bot JID (Production) for live apps.